# Worked example: browser sign-in with Okta for a gateway in Claude Desktop on 3P

A consultancy runs Claude Desktop on third-party (3P) against its own LLM gateway and uses Okta. Some desktops can't yet read `inferenceIdpOidc`, so the administrator uses the deprecated keys, which still work.

**Is an identity provider entry needed?** A gateway that runs its own sign-in and serves `<baseUrl>/.well-known/oauth-authorization-server` needs `inferenceGatewayOidc` left unset. This gateway doesn't, so the object is required.

**Client and issuer.** `clientId` is the one required attribute: the OAuth client ID of the desktop app registration, a public client with PKCE. For `issuer`, the administrator takes the HTTPS discovery URL and removes `/.well-known/openid-configuration`. A trailing slash is kept only if the discovery document's own `issuer` value ends with one. HTTPS `authorizationUrl` and `tokenUrl` values could stand in for `issuer`.

**Flow and port.** `inferenceGatewayOidcAuthFlow` (since 1.25927.0) accepts `browser`, the default system-browser flow, or `broker`, the OS Microsoft Entra broker. Browser sign-in needs the redirect URI `http://127.0.0.1:<port>/callback`. Okta requires an exact port match, so the administrator fixes `redirectPort` at an example value of 8765 and registers `http://127.0.0.1:8765/callback`. `redirectHost` would be `localhost` only if the registered URI specified it.

```json
{
  "inferenceProvider": "gateway",
  "inferenceGatewayBaseUrl": "https://llm.example.com",
  "inferenceCredentialKind": "interactive",
  "inferenceGatewayOidcAuthFlow": "browser",
  "inferenceGatewayOidc": {
    "clientId": "<desktop-app-client-id>",
    "issuer": "https://idp.example.com",
    "redirectPort": 8765
  }
}
```

The gateway must check the token's `aud` claim.

**Headers.** The gateway wants a fixed org ID on every inference request, which goes in `inferenceCustomHeaders`, a key that applies to all providers. It also wants a client's code that varies by chat, task or Code session, so the administrator gives a tag a `header` for that value.